**Removing a plugin marketplace in Claude Code**

A marketplace is a source that Claude Code installs plugins from, and it is declared in a settings file at one of three scopes: `user`, `project`, or `local`. The shell command that takes the declaration away is:

```bash
claude plugin marketplace remove <name> [options]
```

`rm` is accepted in place of `remove`. The argument is the marketplace's name as `claude plugin marketplace list` displays it. The repository, URL or path that was originally given to `add` is not the value to pass.

How much is removed depends on `--scope <scope>`. With the flag, only the named settings scope loses its declaration. Without it, the declaration disappears from all scopes at once. Naming a scope whose settings file never declared the marketplace is an error, reported as `Marketplace 'your-marketplace' is not declared in project settings. Omit --scope to remove it from all scopes.`

The consequences grow when no other scope still declares the marketplace. Claude Code then deletes the marketplace's cache and uninstalls each plugin that came from it. The saved options, secrets and data of those plugins are deleted too, where Claude Code is able to delete them. Someone who only wants fresh contents should use `claude plugin marketplace update`, which keeps the plugins.

A successful run of `claude plugin marketplace remove your-marketplace` reports `Successfully removed marketplace: your-marketplace` (in a terminal, success lines drop the word `Successfully`). Any plugins that were uninstalled are named beneath a heading like `Also uninstalled 2 plugins from this marketplace:`. Getting one of them back takes two steps: add the marketplace again, then reinstall the plugin.